**We retired an old system prompt this morning. I'm used to purging caches after a deploy, so how do I evict the old entry from Claude's prompt cache?**

You can't evict it by hand, because prompt caching on the Claude API has no manual clear. Cached prefixes expire on their own after a minimum of 5 minutes of inactivity, so the retired prompt's entry ages out once requests stop using it. The minimum lifetime is 5 minutes for standard entries and 1 hour for extended ones. After that point entries are deleted promptly, though not immediately, so don't expect removal at the exact second the lifetime ends. Your new system prompt won't pick up the old entry in the meantime, since only requests with identical prompts can access a given cache.